After replaying recorded sessions of a spreadsheet copilot against the Claude API, a developer wants to post results in the team's ticket so colleagues can see where Claude Fable 5.1 dropped reasoning. Pasting the recorded conversations is ruled out, since they contain users' actual text.

The shareable artifact is the `--json` output of `drop_block_probe.py`. This probe tests preserved thinking, the check on Claude Fable 5.1 that the history before each `thinking` block is unchanged. It runs against the first-party API only, not Amazon Bedrock or Google Cloud Vertex AI.

Its JSON output holds request ids, statuses, entries, headers, digests, token counts and file names. It holds no message content. One step comes before sharing: search the output for part of your API key or token. The developer runs that search, finds no match, and attaches the file.